**How to send a cited custom content document with the Python SDK**

A custom content document is a `document` block in the Claude API whose citable pieces you define yourself. The request below uses the Anthropic Python SDK and `claude-opus-5-6`.

```python
client = anthropic.Anthropic()

response = client.messages.create(
    model="claude-opus-5-6",
    max_tokens=1024,
    messages=[
        {
            "role": "user",
            "content": [
                {
                    "type": "document",
                    "source": {
                        "type": "content",
                        "content": [
                            {"type": "text", "text": "First chunk"},
                            {"type": "text", "text": "Second chunk"},
                        ],
                    },
                    "title": "Document Title",
                    "context": "Context about the document that will not be cited from",
                    "citations": {"enabled": True},
                },
                {"type": "text", "text": "Summarize this document."},
            ],
        }
    ],
)
print(response)
```

Build it in four steps.

1. Give `source` the type `content`, and fill its `content` field with a list of content blocks. Here there are two text blocks.
2. Add `title` and `context` if you want them. They are siblings of `source` and `citations`, outside the source object. The `context` field carries information about the document that Claude will not cite from.
3. Turn the feature on with `"citations": {"enabled": True}` on the document block.
4. Follow the document with a text block that holds your instruction, in the same user message.

Citations that point to this document come back with `"type": "content_block_location"`. Each one has five more fields: `cited_text`, `document_index`, `document_title`, `start_block_index` and `end_block_index`. The last two refer to positions in the list of blocks you supplied in step 1.